An engineering leader who wants consistency across a team needs certain hooks, the customizations that act at key points in Claude Code's workflow, to run for code reviews or testing workflows. A maintainer of an open source package wants developers to use it correctly and can supply slash commands, or custom shortcuts, for that purpose. Anthropic calls these cases "enforcing standards" and "supporting users." It lists both among the ways to standardize Claude Code environments around shared best practices using Claude Code plugins.